**Reading versus acting in the athletedata plugin**

The abilities that the athletedata listing in the Claude marketplace gives Claude fall into two groups: answering questions from an athlete's data, and changing something on the athlete's behalf.

| | Reading | Acting |
|---|---|---|
| Training | Training load, fitness, fatigue and form, and their trends | Scheduling and moving workouts in intervals.icu and TrainingPeaks |
| Effort and planning | How training time splits across easy and hard; whether a marathon, half or Ironman goal is realistic in the time available | Adding training to Google Calendar |
| Other areas | Sleep, HRV (heart rate variability), resting heart rate and readiness | Creating strength routines and logging workouts in Hevy; logging meals |

Everything in the reading column begins with a plain-language question, and the listing says that Claude replies from the user's own numbers. The sleep, HRV, resting heart rate and readiness figures are set against that same user's baseline.

Some of the plugin's tool names show a similar split. Two begin with the word analyze: `analyze_dose_response` and `analyze_pattern`. The food log family has four members, `food_log_entry`, `food_log_get`, `food_log_update` and `food_log_delete`. Coaching notes have three, `coaching_note_create`, `coaching_note_get` and `coaching_note_delete`. Within these two families, the names that end in `_get` sit beside names that end in `_entry`, `_create`, `_update` or `_delete`.